Keyword research, competitor analysis, backlinks, site audits and AI search visibility are five kinds of search engine optimization (SEO) work that one Claude marketplace plugin names together in its summary line. That plugin is Ubersuggest, and the service of the same name powers it. The address of its marketplace page is claude.com/marketplace/plugins/ubersuggest-by-neil-patel.